**Is there a way to get at my OpenReplay data from inside Claude?**

Yes. OpenReplay is listed as a plugin in the Claude Marketplace, at claude.com/marketplace/plugins/openreplay. The listing sums up its purpose in one line: "Query and explore your replays and analytics." The page carries an "Add to Claude" link, which opens in a new tab, for adding the plugin to Claude. The plugin covers two kinds of OpenReplay data. One is replays of user sessions, and the other is analytics, such as trends, user journeys and web vitals.